**Iterating effective limit rows in Python**

Each row from `client.beta.organization.spend_limits.effective.list(...)` has a `scope` and an `amount`, and both need a guard in Python. Confirm that `scope.type == "user"` before reading `scope.user_id`. Substitute a label when `amount` is null, because in the Spend Limits API for Claude Enterprise a null amount means the member has no cap.

```python
client = anthropic.Anthropic()

effective_limits = client.beta.organization.spend_limits.effective.list(
    user_ids=["user_01AbCdEfGh"], period=["monthly"]
)

for effective_limit in effective_limits:
    scope = effective_limit.scope
    if scope.type == "user":
        amount = effective_limit.amount or "unlimited"
        print(f"{scope.user_id}: {effective_limit.period_to_date_spend} of {amount}")
```